**Leaf permanence and mixed versions**

A leaf, the entry written for one event in an organization's Access Transparency transparency log (beta, Claude Compliance API), is never modified or re-hashed. Its version, the schema it was written under, stays with it permanently, so a single log can contain several versions. New leaves follow whichever version the log is currently writing. Once a log starts on `0x02`, for example, it uses `0x02` for each new event until the next version begins, including events without `user_profile_id`, that version's optional field.